Iterative text generation describes how Claude builds a reply, including when it is accessed through Google Cloud's Vertex AI. Claude selects one word, appends it to the sequence, and then repeats the entire process to obtain the next word. The reply is therefore not produced in a single pass. It grows piece by piece until a stopping condition is met.